Client-side trimming means that application code cuts conversation history before sending it to the Claude API. When that trimming happens on every turn, the prompt cache restarts on every turn, so it is a costly way to shrink history where latency matters. Context editing and server-side compaction are the alternatives: context editing restarts the cache only when it clears content, and compaction only when it summarizes.